During code review, Aisha notices that a teammate's handler for code execution results has only two branches, one for an error and one for a result. She suspects that a case is missing.

She is right: there are three. In the Claude beta Messages API, `BetaCodeExecutionToolResultBlockContent` is a union, meaning that a value is one of several listed types. Its members are:

- `BetaCodeExecutionToolResultErrorObject`
- `BetaCodeExecutionResultBlock`
- `BetaEncryptedCodeExecutionResultBlock`

The param version, `BetaCodeExecutionToolResultBlockParamContent`, also has three members:

- `BetaCodeExecutionToolResultErrorParam`
- `BetaCodeExecutionResultBlockParam`
- `BetaEncryptedCodeExecutionResultBlockParam`

The branch her teammate left out is the encrypted result block. Aisha also points out a naming detail: the error member ends in `ErrorObject` in the first union and in `ErrorParam` in the second, while the other two members simply gain the suffix `Param`.